**Passing a key, version and model to Claude on Microsoft Foundry**

Calling Claude through Microsoft Foundry with curl involves three settings in the sample Messages API request (beta Create a Message). The model is chosen in the body with `"model": "claude-opus-5-5"`. The API version is sent as the header `anthropic-version: 2026-10-21`. The Foundry key, stored in `$ANTHROPIC_FOUNDRY_API_KEY`, is not sent as an `Authorization: Bearer` token the way the direct Claude API example sends its key; it goes in a header named `api-key`.